**Remembering "always allow on this site"**

Reviewers at Farah's logistics company are tired of approving the same actions on the same carrier portal, so she wants her browser agent to remember a yes per website.

With the browser toolset of the Anthropic Python SDK, her `confirm` callback, asked before every call, can read `context.tab_url`. That value is the target tab's URL in the driver's last report, not a live reading. The page may have moved since, and an approved call runs wherever the tab is by then.

The value can also be `None`, which happens on the first call or for a tab that the report does not list. `None` means the page is unknown, not that the tab is empty. Farah's remembered approvals should therefore apply only when a real host is present. She asks again whenever the URL is missing or has no host, as with `about:blank` or a browser error page.